**Where can the Claude apps gateway sign-in keys be set on a machine?**

*Does the gateway URL have to be in the JSON file, or can the registry or a plist carry it?*

Any managed source on the machine works. Claude Code honors `forceLoginGatewayUrl`, `gatewayInternalNetworks`, and the `"gateway"` value of `forceLoginMethod` from these places:

- `managed-settings.json`
- the macOS plist
- the Windows HKLM registry
- a policy helper

Be careful when mixing them. If you deliver settings through Group Policy on Windows or a configuration profile on macOS, Claude Code ignores most keys in `managed-settings.json` by default, so the file's keys need to be in that policy or profile too.